# Decision guide: should local deletions reach the memory store?

On a self-hosted Claude Managed Agents environment (beta on the Claude API), the agent works on a local copy of each memory store, and your worker syncs that copy with the store. The `EnvironmentWorker` option `memory_sync_deletions` (Python; `memorySyncDeletions` in TypeScript, `MemorySyncDeletions` in Go) decides what happens in the store when the agent deletes a file locally. Uploads and downloads behave the same under every value.

| Your goal | Value | Go constant |
| --- | --- | --- |
| Let deletions take effect | `"enabled"` (default) | `environments.MemorySyncDeletionsEnabled` |
| Observe before committing | `"log_only"` | `environments.MemorySyncDeletionsLogOnly` |
| Keep the worker from deleting | `"disabled"` | `environments.MemorySyncDeletionsDisabled` |

Choose `"enabled"` when the agent should be able to remove memories. The store's copy is deleted once a later sync confirms that the file is still gone. Choose `"log_only"` as a trial: the checks are identical, yet the worker only logs what it would have deleted. Choose `"disabled"` when the worker should never delete from the store.

**Which worker do you run?** The `ant` CLI worker always uses the defaults, so it runs in `"enabled"` mode. The other values require an SDK worker. Set this option and its companion, `memory_sync_interval`, at every place that constructs an `EnvironmentWorker`, including a webhook handler.

**How do your sessions stop?** Even under `"enabled"`, a deletion may not reach the store. If you stop a worker gracefully mid-session, or stop the session's work item, new and changed files are uploaded and the store directories are removed, but no deletions are sent. The deleted memory stays in the store unless an earlier sync already removed it.